**The adapted transcript example in discover-brand**

The discover-brand reference in Tribe AI's Brand Voice plugin for Claude Cowork rescores a made-up sales-call transcript to show adaptive scoring, the mode used when no formal brand guidelines exist. Explicitness rises from 0.2 to 0.5 and the CONVERSATIONAL trust weight from 0.6 to 0.85:

```
(1.0×0.30 + 0.5×0.25 + 0.4×0.20 + 0.7×0.15 + 0.4×0.10) × 0.85 = 0.552
```

The same transcript scored 0.345 under default weights. Its stated 0.552 clears the 0.5 threshold for deep fetch, the stage where material is fully retrieved and analyzed, so conversational sources meaningfully contribute to guideline generation.